Once deleting a user profile has taken it off a Claude API Workspace, that Workspace can't be given a user profile a second time. A fresh Workspace has to be created for the profile instead. The Update Workspace endpoint, `POST /v1/organizations/workspaces/{workspace_id}`, reports this situation with HTTP status 400 and the error code `user_profile_cleared` in the response body.